**Internal help desk reply: "Our Claude API jobs work, but nobody can use claude.ai"**

Hi Marcel,

Thanks for sending the firewall export. Your two symptoms involve different network paths, so I'll take them in turn.

**Why the API jobs are unaffected.** Your team uses Claude Models on Google Cloud (Anthropic managed). Those requests travel to Google Cloud's gateway at `claude.googleapis.com`, which passes them on to Anthropic, so they aren't addressed to Anthropic's inbound IP addresses. The group on Claude Platform on AWS is in a similar position: their endpoint, `aws-external-anthropic.{region}.api.aws` with the workspace's AWS region in place of `{region}`, resolves to AWS IP address ranges. Working API jobs therefore tell us nothing about access to claude.ai.

**Why claude.ai is blocked.** The export has one Anthropic rule, and it admits incoming connections from `160.79.104.0/21`. That is an outbound range, which Anthropic uses to call our systems. You noted that it contains `160.79.104.0/23`, the inbound range we connect to. The nesting is deliberate, but the rule governs one direction only. Our network restricts outgoing traffic, so it needs its own outgoing entries:

```text
160.79.104.0/23
153.61.224.0/22
```

**What could still fail afterwards.** Both claude.ai and Claude Console pull resources from hosts that these ranges don't include. Sign-in loads a browser check from hCaptcha and can fail if the check can't load, so please include these names in the same change request:

```text
hcaptcha.com
*.hcaptcha.com
```

Keep the existing incoming rule as a separate entry from the new outgoing ones.

Dana, IT Service Desk